`plugin.json` is a plugin's manifest, and the copy Claude writes when exporting a Create with Claude plugin as a folder needs your review before submission to Anthropic's directory. Unzip the folder, then compare the file with the documentation on writing a plugin manifest. Two problems can turn up. Claude may add fields that the manifest doesn't use, and it leaves placeholders, your name for example, that you have to fill in yourself. This applies to exports from conversations in claude.ai and the Claude desktop app.